A developer at a small logistics startup spots what she thinks is a typo in one of Anthropic's example projects and wants to report it or send a fix. The project is anthropics/launch-your-agent on GitHub, a Claude Code skill that helps a technical founder build agents on Claude Managed Agents.

Before opening anything, she checks its CONTRIBUTING.md file. It describes the repository as "a lightweight-track reference release" and says "it is not maintained and is not accepting external contributions (issues or pull requests)." That rules out both routes she had in mind: a bug report filed as an issue and a fix submitted as a pull request. The README agrees, calling it a reference implementation that is not maintained and not accepting contributions.

Her correction therefore belongs in her own copy. CONTRIBUTING.md says users are free to fork the repository and adapt it under the Apache 2.0 license.